A teacher who lays out classroom worksheets has read that Claude can automate tasks in her design program, but she cannot find where to turn the connection on.

The controls are inside the design program itself. The connection is the Affinity MCP server, which links Claude to the Affinity by Canva desktop app, and enabling it takes two steps. First, she opens Affinity by Canva. Then she goes to Settings, where the MCP Server configuration options are found.

Two conditions apply. The server runs locally on her device and is active only when Claude desktop and Affinity are both running. She also needs to keep up with the latest version of the Affinity desktop app.